While reading a dispatcher in his team's tunneling software, Omar sees that it handles a data message even if the two sides have not yet exchanged keys, although the protocol allows that message only afterward. He needs a name for the problem. The Early Reachability Audit in the Claude Security plugin for Claude Code calls this being early against the protocol state boundary.

The boundary applies when the protocol permits a message type only after a transition, but the implementation processes it earlier. Example transitions are version agreed, keys exchanged, channel opened and session bound. The audit tells Claude to recover the protocol state machine from the code and compare implemented against required message ordering. Input processed before the transition supposed to gate it, as in Omar's dispatcher, is a state-ordering gap and is reported as a finding.